**Q: So I don't have to write the parallel fan-out myself in the research-desk workshop? It looks like `analyzeMany` is already done.**

That's right. In this Claude Managed Agents workshop from Anthropic's cwc-workshops repository, `analyzeMany` in `src/lib/analysis.ts` ships already implemented. It is a bounded fan-out: a small worker pool over `analyzeTicker`, with a concurrency ceiling that is yours to set. Two parts of the app rely on it. The Scorecards tab uses it from Act 3 onward, and the handler for the head of research's `dispatch_analysts` tool uses it in Act 5, which is when the workshop suggests reading through the function.